A team that no longer wants its morning metrics post in Slack, or that wants to see what is scheduled, has two options available later: listing the scheduled work and cancelling it. Both apply to work scheduled with Claude Tag, including a recurring metrics report created by one `@Claude` message. Setting up the report is therefore a reversible step.